**Q: My assistant writes a lot of my emails, and a few colleagues are curious too. Can I share the /my-voice skill I made in Claude Cowork, or is it strictly for me?**

`/my-voice` is personal by design, since it's a profile of how you write, but there are two good ways to spread it. An EA or comms partner who drafts on your behalf is the right person to receive your version, so you can share it with your assistant. Your colleagues, who write as themselves, can build their own the same way you did: have Claude read their sent messages, describe their tone and style, and save the profile as a skill.